**Won't our developers have to switch to some new tool to use Claude agents with GitLab?**

GitLab's Claude Marketplace listing says they won't need to leave their current way of working. One of the capabilities it lists is "Work in the tools your teams already use." The listing explains that you connect GitLab with Claude-powered agents so that developers stay productive without leaving their existing workflow. In other words, the agents are connected to GitLab, and developers carry on in the workflow and tools they already have. Staying productive in this way is the benefit GitLab claims in the listing.